**Endpoint for sending a Zoom Team Chat message? I assume it's a POST to something under `/chat/users/me`.**

That's right. The team-chat skill of the Zoom plugin, a partner-built Claude plugin in the GitHub repository anthropics/knowledge-work-plugins, gives this request for sending a message through the Zoom Team Chat API:

```
POST https://api.zoom.us/v2/chat/users/me/messages
```

The method is `POST`, the host is `api.zoom.us`, and the path is `/v2/chat/users/me/messages`. In the skill's "Send Your First Message" example, this call belongs to the Team Chat API, so the message it creates is sent as the authenticated user. The example pairs the endpoint with a small JSON payload holding the message text and the ID of the target channel.